A Rust developer who wants to use Anthropic's Admin API through the official SDK has to opt in, since the `anthropic` crate keeps that support behind a Cargo feature, meaning a switch set on the dependency. The feature to enable is named `admin`, and running `cargo add anthropic --features admin` turns it on. The Rust SDK itself is a beta release, so minor versions before 1.0 can include breaking changes.